A fintech developer is building a notifier that emails employees about the connectors they asked for in Claude. The draft code stores a single `id` variable for every URL and plans an extra directory lookup to find email addresses.

Both choices need changing. The Admin API's Connectors API, in beta for Claude Enterprise, uses two path identifiers:

```text
GET /v1/organizations/connectors/{connector_id}
GET /v1/organizations/connector_requests/{directory_connector_id}/requesters
```

`{connector_id}` takes a connector's `id`. `{directory_connector_id}` takes the `directory_connector.id` found on a request or on a block, which marks a connector blocked from requests. The code should keep them in separate variables.

The directory lookup can go, because any entry that names a member includes that member's user ID, name, and email address. Every call needs the `anthropic-beta: ce-connectors-2026-09-16` header, and the API isn't available to organizations with HIPAA readiness enabled.